Prompt-building code, meaning the path that assembles `tools`, `system` and `messages`, decides whether Claude API prompt caching works. It has to be designed around the prefix-match constraint: a change anywhere in the prefix invalidates everything after it. With the ordering right, most caching works for free. With the ordering wrong, `cache_control` markers cannot fix the problem, however many of them are placed in the request.